A release engineer at a mobile game studio sees dozens of proposed code changes arrive every day, and the few human reviewers cannot examine each one closely before it merges. Anthropic's Code Review skill addresses this by setting up automated reviews of pull requests (PRs), the proposed changes that wait to be merged into a codebase.

Anthropic's cybersecurity page presents the skill under the heading "Ship secure code in your CI/CD workflow," placing the review inside the continuous integration and delivery pipeline that builds and ships the software. Anthropic lists three kinds of problem that the reviews are meant to catch: logic errors, security vulnerabilities and regressions, meaning changes that break something that used to work. The stated scope is the team's full codebase.